After a week of experiments, Tomás has several leftover test configurations in his organization and wants his Rust cleanup job to wipe them every Friday. He looks for a removal call next to the one that created them and finds nothing.

The objects in question are Claude Tag bundles, the beta organization resource that plugins, repositories, credentials, domains and targets sit under. In the Anthropic Rust SDK they are managed through `client.beta().organization().claude_tag().bundles()`, which offers four methods: `create`, `retrieve`, `update` and `list`. No `delete` method exists there for a bundle itself.

Tomás's job can find the test bundles with `list`, inspect one with `retrieve` and change it with `update`, but it can't remove a bundle through this accessor. The `delete` methods that do exist are one level down, on a bundle's `credentials()`, `domains()` and `targets()`.